Halfway through a migration, a solar installer's quoting tool sends some Claude requests with its old API key and the rest with Workload Identity Federation tokens, which are short-lived credentials. The report filtered to the old key keeps shrinking, so the developer runs a second query and adds the numbers by hand.

The Usage and Cost Analytics API can return both in one request for a Claude Console organization. Requests made without a key have `api_key_id: null`, and an empty entry in the `api_key_ids[]` filter includes them:

```text
GET /v1/organizations/analytics/usage?starting_at=2026-09-01T00:00:00Z&ending_at=2026-10-01T00:00:00Z&api_key_ids[]=apikey_01Rj2N8SVvo6BePZj99NhmiT&api_key_ids[]=
```

Values of one filter combine with OR, so the key's traffic and keyless traffic both match. The empty entry also brings in other keyless usage, such as Claude Console requests. This beta API requires `anthropic-beta: analytics-usage-cost-2026-08-24` and `anthropic-version` headers.